Kwame, an IT administrator at an engineering consultancy, opened the firewall for a few Anthropic addresses he saw in his logs. He then tested the link between Claude Code and the firm's self-managed GitHub server and got a mixed result:

```
Connection test passed, but a second test failed.
```

This message comes from the connection test for GitHub Enterprise Server (GHES), which Claude Code supports on Team and Enterprise plans. The second test connects the way Anthropic-hosted cloud sessions do, and it can use different IP addresses than the first test. Because Kwame's GHES instance is behind a firewall, the fix is to allow all of Anthropic's outbound IP addresses instead of a hand-picked subset. Afterward he can check again from **Organization settings > Git providers** by opening the connection's **More options** menu and selecting **Test connection**.